**In a connector's tool policy, if a tool has no entry of its own, that means no limit applies to it, correct?**

Not when there is a `*` entry. In the beta Connectors API, part of the Organization API on the Claude Platform, a `BetaConnectorToolPolicy` object describes the most that members may allow for one tool, and an owner sets it. It works as a ceiling on what members can permit. The entry named `*` covers every tool that lacks an entry of its own, so a tool without a specific entry falls under the `*` policy.